**Helm 4.0.0–4.1.0: a range to skip on newer GKE**

Helm 4.0.0 through 4.1.0 are versions to avoid when self-hosted Claude Managed Agents runs on GKE 1.36.3-gke.1767000 or later. The problem doesn't show at install time, because the sandbox chart (`cma-sandboxes`, which runs the dispatcher and sandbox pods) goes in normally. It can appear afterward, when the chart refuses a `helm upgrade`.